The `sub` claim identifies the Okta service application on any access token that the app obtains through the OAuth 2.0 `client_credentials` grant, because Okta fills it with the app's Client ID. In Workload Identity Federation with the Claude API, an Anthropic federation rule uses this by putting the same Client ID in `match.subject_prefix`:

```json
"match": {
  "subject_prefix": "0oa1b2c3d4e5f6g7h8i9",
  "audience": "https://api.anthropic.com"
}
```

Here `0oa1b2c3d4e5f6g7h8i9` is an example Client ID, and a real rule carries the ID that Okta generated for the app.